What should an agent write down for its future runs, and what should it leave out? Corrections belong in the notes, and so do approaches that were confirmed to work, each with the reason it mattered. Anything already captured in the repository or the chat history stays out. Every lesson gets its own file, headed by a single-line summary. An overlapping lesson updates the existing note instead of adding a duplicate, and a note found to be wrong is deleted. These rules make up the recommended memory-system prompt for Claude Fable 5.